A running Claude Managed Agents (beta) session cannot be archived or deleted, and on Claude Models on Google Cloud (Anthropic managed) it survives a revocation of Google Cloud access. Start with a `user.interrupt` event, sent alone. If a schedule drives the agent, pause or archive its deployment too. Have the issuing service rotate a possibly exposed key. Open workflow runs outlast the interrupt, so ask the agent to stop them in a `user.message`. Once the session reaches `idle`, archive it to retain the history or delete it permanently. These steps make up the standard procedure for stopping an agent.